**Q: I came across the Common Room plugin in Anthropic's knowledge-work-plugins repo. Does its call prep treat every sales call the same, or does it know about different kinds?**

It distinguishes six kinds. The partner-built Common Room plugin, which connects Claude to Common Room's MCP server for sales rep workflows, includes a call-prep skill, and that skill has a reference file called the call-types guide. It sits at `partner-built/common-room/skills/call-prep/references/call-types-guide.md` in the anthropics/knowledge-work-plugins GitHub repository. For each type of call, the guide states a goal and lists prep steps. The six types are Discovery, Demo, Expansion, Renewal/Retention, QBR (Quarterly Business Review) and Save/Risk.